Wen juggles several Google Cloud projects for different clients. Her Python script got an answer from Claude, but she isn't sure which project it went through, and she has been checking with `gcloud config get-value project`.

That command doesn't settle it on Claude Models on Google Cloud (Anthropic managed). The Python client `AnthropicGoogleCloud` takes its project ID from the environment variable `ANTHROPIC_GOOGLE_CLOUD_PROJECT`, and gcloud may point at a different project. In the terminal that ran the script, she checks the variable:

```bash
echo "$ANTHROPIC_GOOGLE_CLOUD_PROJECT"
```

The value should be the project that was prepared for Claude. Should the client ever report that the workspace ID is missing, she sets both variables again in that terminal:

```bash
export ANTHROPIC_GOOGLE_CLOUD_PROJECT="my-project-id"
export ANTHROPIC_GOOGLE_CLOUD_WORKSPACE_ID="wrkspc_01AbCdEf23GhIj"
```

The values shown are placeholders for her own project ID and workspace ID.